**Our change-approval board wants a scope for the ticket "accept Enterprise Frontier Safeguards terms" on Claude Platform on AWS. Can I list just the new workspace?**

That scope is too narrow. Accepting the terms for Enterprise Frontier Safeguards (EFS, in beta) reaches past the workspaces you intend to run it in, so put three changes on the ticket and have the board read them first. One: Access Transparency, which logs Anthropic personnel access to the data it covers, can't be turned off once it's on. Two: the Compliance API turns on and starts recording activity, including for other eligible organizations linked to your Verification Portal profile. Three: Anthropic can copy data to your storage, meaning that workspaces configured to retain data may keep copies of API requests and responses.